**Q: I'm a member of more than one organisation on Oneteam. Once the connector is added to Claude, does each tool act across all of them together?**

No. According to Oneteam's listing in the Claude marketplace, every tool in the connector operates on one organisation that you belong to. Two limits follow from that wording: a tool works on a single organisation, and you have to be a member of it. The connector can still list your organisations, and it includes a tool named `list_my_organisations`. Its general purpose, as Oneteam puts it, is to give Claude native access to your Employee Experience Platform so that you can run and analyze your organisation through natural language.